**Q: When Claude Code prints an API error, should I just hit enter and resend right away? Does it try again on its own first?**

It already has, where a retry applies. Claude Code retries transient failures up to 10 times with exponential backoff, meaning each wait is longer than the last, before it shows you an error. By the time a runtime error appears on screen, Claude Code has made whatever retries apply to that failure.

The number 10 is an upper limit and not a promise for every error. Some failures get fewer attempts, and some get none. In particular, Claude Code doesn't always retry a failure that arrives partway through Claude's response. This behavior applies across the Claude Code CLI, the Desktop app, and cloud sessions.